The Motherboard connector lets Claude look up and search four kinds of records in a company's Motherboard workspace: service tickets, equipment, parts and assemblies. Claude can also follow the relationships between those records, for example which parts go into a given assembly and how many of them it takes. Motherboard itself is a service knowledge platform for teams that maintain complex equipment and robotic fleets.